A Claude API key that never expires reports `null` as its expiry, while a key with an end date reports an RFC 3339 datetime string. That value sits in `expires_at`, so code reading it has to handle both cases. The moment the key was made is an RFC 3339 string in `created_at`. Both fields are part of the `BetaAPIKey` object returned by the beta organization endpoint Disable API Key.